**I've heard the Zoom Video SDK for Windows is C++ only and just does basic audio and video. True?**

That's mistaken on both counts, according to the Zoom plugin's `video-sdk/windows` skill in Anthropic's knowledge-work-plugins repository. The SDK is a C++ library, but .NET applications can use it from C# through a C++/CLI wrapper.

Its features also extend well past audio and video. The skill lists live streaming to RTMP endpoints such as YouTube, in-session chat and command channels, and live transcription, which is real-time speech-to-text. It also names subsessions (Zoom's breakout room support), a collaborative whiteboard, and annotations on shared screens.